# Message Batches API: questions from the support queue

These entries cover common problems with the Message Batches API, which processes groups of Messages requests asynchronously.

**"Creating my batch returned a 413."**
The batch request is probably too big. Its total size must stay within 256 MB, and going over might produce a 413 `request_too_large` error. Divide the dataset into several batches, a practice that also makes very large jobs easier to manage.

**"My batch finished 28 and a half days ago and the results are gone."**
Look at `created_at`. The 29 days of availability run from the batch's creation time, and `ended_at` plays no part. A batch that took most of a day to process can pass the 29-day limit before 29 days have elapsed since it ended.

**"Another service of ours can't read the batch."**
Compare Workspaces. A batch and its results are isolated in the Workspace where the batch was created. Only API requests in that same Workspace, or users permitted to view Workspace batches in the Console, can access them.

**"I can see the batch in the Console but can't download results."**
Console downloads of batch results can be disabled for a whole organization or for an individual workspace. Find out whether either setting applies to you.

**"Many requests failed validation."**
Before the next submission, dry run one request of the same shape through the Messages API. That helps avoid validation errors across the batch.

**"We found out about failures days later."**
Monitor the processing status of each batch regularly, and add retry logic for the requests that failed.